**Q: I couldn't find anything like a "channel actions" scope for Zoom Video Management. Am I right that the Channel actions endpoint just shares the scope used for updating a channel?**

Yes, that's correct. In the granular OAuth scopes reference shipped with the oauth skill of the partner-built Zoom plugin (`anthropics/knowledge-work-plugins`), the "Channel actions" endpoint has no scope of its own. It is listed with `video_mgmt:update:channel` and `video_mgmt:update:channel:admin`, the same pair shown for "Update channel". A granular scope names a product, an action and a resource, and here both endpoints fall under the `update` action on the `channel` resource of `video_mgmt`. There is no separate actions scope to look for in the Channels table.